**`anthropic-version` and `anthropic-beta` on Bedrock Stream Events**

`anthropic-version` and `anthropic-beta` are the two Anthropic headers of Stream Events, the beta endpoint that streams a Claude Managed Agents session's events on Amazon Bedrock. Both are listed as optional: the first takes a string, and the second takes an array of beta values. Anthropic's sample curl request includes both, setting the version to `2026-10-21` and the beta to `managed-agents-2026-04-01`:

```bash
-H 'anthropic-version: 2026-10-21' \
-H 'anthropic-beta: managed-agents-2026-04-01'
```